Certified queries are a Claude Data feature that lets an organization's data team mark the official queries it has approved. Once the team has certified a query, new dashboards can reuse it. Any chart built on a certified query carries a badge, so the certification shows on the chart itself. Anthropic's Claude changelog described the feature this way when it announced that certified queries had left beta and become generally available.